`eventId` identifies an upstream event in the Model Context Protocol (MCP) Events extension (SEP-3415, created 2026-10-05). The server assigns it, and it SHOULD be the upstream system's own stable identifier. The purpose is client-side deduplication: when the same upstream event is delivered by two paths, such as a webhook emit and a poll backfill, the two copies have to collapse into one. A server SDK generates an `eventId` only when the author supplies none.